Fund Admin is a plugin listed in the Claude plugin marketplace at claude.com/marketplace/plugins/fund-admin. Its listing describes it as a set of fund administration and finance ops skills. The areas it covers are general ledger (GL) reconciliation, break tracing, accruals, roll-forwards, variance commentary and net asset value (NAV) tie-out.